# Taking an end customer off zero data retention with the Claude API (Python)

When a company that offers zero data retention (ZDR) on Claude Platform ends it for one of its customers (an end customer), two separate things are involved. One is how that customer's requests are sent. The other is the eligibility mark, the `efs_edc_20261119` key in `policy_attestations` on the customer's user profile. The order is traffic first, mark second.

## 1. Stop sending the requests with ZDR

This step is what ends ZDR. Deleting the mark doesn't do it for you, so requests that your workload sends with ZDR have to be changed on your side before you touch the profile.

## 2. Decide whether the mark goes

Check whether the end customer also has Enterprise Frontier Safeguards through you. If they do, keep the mark and stop here. Remove it only when they don't.

## 3. Clear the key

Update the user profile through the beta method and pass the same beta that was used for marking, `platform-efs-attestation-2026-11-05`. The value to send is `null`, which the Python SDK takes as `None`:

```python
import anthropic

client = anthropic.Anthropic()

profile = client.beta.user_profiles.update(
    "uprof_011CZkZCu8hGbp5mYRQgUmz9",
    policy_attestations={"efs_edc_20261119": None},
    betas=["platform-efs-attestation-2026-11-05"],
)

print(profile.policy_attestations)
```

Replace the `uprof_` ID with that of your end customer's profile.

## 4. Read the response

After a successful removal, `efs_edc_20261119` no longer appears in the printed `policy_attestations`.